A community theater's stage manager has two documents ready in Claude: a rehearsal schedule written in Markdown for the cast, and a show announcement formatted as HTML that he wants anyone to be able to open. He wonders whether one tool can put both online.

With the grtwo-docs plugin for Claude, it can. The plugin accepts either Markdown or HTML, so neither document has to be converted to the other format. Content goes out as a grtwo-docs link, and that link can be public or restricted. He could make the announcement public and publish the schedule as a restricted link. Each publish returns a URL, so he ends up with one address per document to share. Using the plugin takes a grtwo-docs account connected by OAuth and a Pro or Pro Plus subscription.